`compartment_id`, the encryption compartment identifier on the Anthropic Terraform resource `anthropic_beta_workspace`, also serves for key validation on Claude Platform on AWS. According to the resource's documentation, an organization's own customer-managed encryption key (CMEK) is validated there against the Workspace's own value when the key is attached, and no separate validation value exists. If the key policy uses the compartment condition, add the value to it before attaching the key. For organizations not on that platform, the key configuration required by the CMEK integration guide includes a separate value used during key validation.